After a computer-use run ends, a developer may want to check which screenshots the model saw and what it decided. In Anthropic's computer-use-best-practices quickstart (claude-quickstarts repository), the README says the easiest way is a browser page that renders a chosen run like a chat. Tool results appear with their text and screenshot inline, tool calls appear as code blocks, thinking can be collapsed, and user and assistant messages are included. Runs are picked from a sidebar with the most recent on top. This is the trajectory viewer, launched with:

```bash
python -m streamlit run dev_ui/trajectory_viewer/app.py
```